No more than 100 TCP ports are reported when the Claude Compliance API records the creation of an agent proxy rule, the kind of rule that decides how a session's matching outbound requests are handled. A rule configured with a larger set still gets a capped list, and the `ports_truncated` boolean signals the omission. The list itself is the `ports` field of `ccr_agent_proxy_rule_created`, returned by `GET /v1/compliance/activities`, with numeric values like 443. Check `ports_truncated` before treating `ports` as complete.